**MCP App frame blocked as mixed content in the Inspector**

When the MCP Inspector web client is loaded over `https://` with default sandbox settings, the frame for an MCP App (a tool that carries UI) is blocked as mixed content. The cause is the sandbox URL, which defaults to unencrypted `http` on the address that the Inspector binds. How the page became `https` makes no difference. A proxy in front produces this result, and so does enabling TLS with `INSPECTOR_TLS_KEY_PATH` and `INSPECTOR_TLS_CERT_PATH`, since those two variables apply to the UI listener alone.